If an estimate of Claude Code's return rests on an assumption that doesn't fit your organization, you can replace that assumption. Every input can be clicked and adjusted, after which the estimates recalculate. You can also see how each number is produced, because all of the formulas are shown inline. This adjustable view is the Value tab of Claude Code analytics, which summarizes usage and cost data.